**Questions and answers about Rocket Lawyer in Claude**

*What is it?*
Rocket Lawyer is a Claude marketplace plugin, found at claude.com/marketplace/plugins/rocketlawyer under the description "Attorney access for contract reviews & legal protection". It links people inside Claude to Rocket Lawyer's network of attorneys.

*What sorts of matters does it cover?*
Its listing mentions three: a document that needs a closer look, a complex situation, or simply a quick question. In each case Claude can connect the user directly with the attorney network to talk the matter through.

*How does a user reach an attorney?*
Rocket Lawyer's listing says that describing the matter to Claude is enough. Someone with a legal question, or with a situation that calls for an attorney's judgment, explains it in the chat and is matched with a Rocket Lawyer attorney.

*Does location matter?*
Yes. According to the listing, the matched attorney is one in the user's jurisdiction.

*Which tools does the plugin give Claude?*
There are ten tools, meaning named operations that the plugin supplies. Three names refer to questions or asking: `ask_an_attorney`, `get_all_questions` and `get_question_status`. Two refer to consults: `create_consult` and `submit_consult`. The remaining five are `check_entitlement`, `get_attorney_availability`, `get_practice_areas`, `get_rocketlawyer_legal_options` and `prepare_document_upload`. The listing shows the tool names without individual descriptions, so this grouping rests on the wording of the names alone.